**sources/docs/ and sources/INDEX.tsv in Clinical Trial Forecast**

`sources/docs/` is the folder that holds the documents a person supplied to a run of Clinical Trial Forecast, a skill in the anthropics/life-sciences repository that returns a trial's probability of success with a cited report. Those documents are listed in `sources/INDEX.tsv`. A prompt may name some other document folder, but any such folder does not exist in the run.